A school district administrator opens a new Slack channel for the science teachers and writes one API call that he expects will both prepare the channel and give it a Claude Tag Bundle. The beta Attach Bundle endpoint of the Claude API, `POST /v1/organizations/claude_tag/bundles/{bundle_id}/targets`, does only the second job. It requires the Slack channel, or the Slack workspace when that is the target, to be set up beforehand, and attaching a Bundle never sets a channel up. His script has to run in the other order: the science channel is set up first, and only after that does the attach request go out with the channel's `slch_` identifier.